**`cma-egress` as the condition for environment variable credentials**

`cma-egress`, the egress gateway, is a proxy between sandboxes and the internet in self-hosted Claude Managed Agents. It is off by default, and the server accepts environment variable credentials only while it is on. Such a credential leaves a placeholder in the sandbox, and the gateway puts the real secret into requests. The hosted guides call these credentials unsupported with self-hosted sandboxes, but that statement describes the hosted service and doesn't cover a self-hosted server.